**Q: Quick check: on message threads, is a fallback model always attempted after a refusal?**

Not always. Server-side fallback is the Claude API beta (`server-side-fallback-2026-07-01`) that retries a refused request on another model and returns one response. On a message thread, the API might skip a fallback model, so don't build thread logic on the assumption that each model gets an attempt.

The response shows what happened on a given turn. A `fallback_message` entry in `usage.iterations` signals that a fallback model ran, and the top-level `model` names the model that produced the returned message. Requests that continue a thread also never start or use sticky routing, which sends later turns directly to an earlier fallback model.